**Replacing the credit line on commits**

A freelance developer, Santiago, ships client work through a Claude Agent SDK agent. Each commit ends with a credit line and each pull request has a footer, and he has been amending them by hand because his client prefers its own wording.

Claude Code's `attribution` setting controls both. `attribution.commit` holds the text used for the `Co-Authored-By` commit trailer, and `attribution.pr` holds the pull request footer. Setting the keys to his own text changes what is added, and setting them to empty strings removes the trailer and footer. In the Agent SDK he passes them through the `settings` option. This TypeScript fragment supplies custom wording:

```typescript
settings: {
  attribution: { commit: "Prepared by the release bot", pr: "Opened by the release bot" }
}
```

To remove both, he writes `attribution: { commit: "", pr: "" }`.